**The ID is gone, but deletion may still be running**

A `404` for a Slack channel's `slch_` ID right after a delete request doesn't show that every piece of data has been erased yet. Only the settings and Bundle attachments disappear immediately, and the remaining deletion proceeds in the background. A `400` on the delete request is a different signal, one that calls for a look at the channel removal rules. Both responses relate to channel removal in the beta Claude Tag API, which serves Claude Enterprise organizations exclusively.